**Our grader script crashed on six cases last night. Where is that supposed to show up, and how much detail should we keep?**

In the `/claude-api build-eval` layout for Claude apps, those six go in `errors.jsonl`, the sidecar for attempts that yielded no scorable output. A grader crash is one such failure. The others are an API error that persists after retries, a tool exception, hitting the per-case wall-clock ceiling, and a served model that doesn't match the requested one.

Write one line per failed attempt. Each line records the failure class and the retry count, plus `model` and `usage` if the call completed, since a failed call that was billed still counts as spend. The eval report then displays each variant's error count beside its case count.